**Our contact list is a mess, honestly, with the same people entered twice all over the place. Can the Windsor.ai plugin for Claude help me spot them?**

Run the /duplicate-contacts slash command from the Windsor.ai for CRM plugin. It lists contacts that share an email address or a phone number, which is how it surfaces likely repeat entries. The output also includes contacts that have no email at all. The command is meant for CRM cleanup and is one of four slash commands in the plugin, alongside /new-leads, /pipeline-report and /weekly-crm-summary.